Claude Sonnet 5.5, the second model in Anthropic's Claude 5.5 family, is available on five platforms. Anthropic lists them as the Claude API, Amazon Bedrock, Claude Platform on AWS, Google Cloud, and Microsoft Foundry. Amazon Bedrock and Claude Platform on AWS appear as two separate entries in that list, which comes from Anthropic's changelog announcement for the model.